**Q: The video from my virtual camera reaches the Zoom meeting, but the colors are wrong. I'm passing OpenCV's BGR buffer unchanged through the Windows Meeting SDK. Is the pixel format my problem?**

Yes, the pixel format is the cause that the Zoom plugin's send-raw-data guide names for this symptom. For video sent through the Zoom Meeting SDK for Windows, it traces wrong colors to sending BGR data where YUV is expected, and its fix is to convert the frames to YUV420 (I420) before sending. With OpenCV, convert each BGR frame and send the result in place of the original buffer:

```cpp
cv::Mat yuv;
cv::cvtColor(bgrFrame, yuv, cv::COLOR_BGR2YUV_I420);
```